Child organization API keys have defined limits under Claude centralized management, in beta on Enterprise plans. Admins of a child organization (an individual Claude organization under the company's parent organization) can still create keys scoped to their own organization. They can't create a key that works across every organization, nor turn one back on after it is disabled. A key scoped to one organization can't read sign-ins or other parent-level events, such as changes to Require SSO; a key that works across every organization is needed for those.